**Q: What was in 3.21.0 of the Anthropic Java SDK? It came out the same day as 3.20.0, so I assumed it was just a bug fix.**

It was a feature release, although a small one. Version 3.21.0 of the Anthropic Java SDK, dated 2026-12-10 like 3.20.0, listed two API features. It added an error code named `mcp_server_name_invalid`, and it added reporting of automatic approvals of spend-limit increases.

If your error handling needs to recognize `mcp_server_name_invalid`, or if you want to see when an increase to a spend limit was approved automatically, 3.21.0 is the version that introduced the support. Version 3.20.0 covered different ground, such as Project tags in the Admin API.